A care coordinator at a home health agency wants the Claude app on her work computer to carry out multistep tasks on patient intake forms. Her agency is on Claude Enterprise and has accepted Anthropic's Business Associate Agreement (BAA), so she assumes the work is covered.

She is describing Cowork in Claude Desktop, and an accepted BAA is not enough for it. Cowork in Claude Desktop is covered as an Eligible Service only when the HIPAA configuration is applied to both Claude Code (local mode) and Cowork (local mode), and only under versions of the BAA accepted after 12/2/25. The organization's Primary Owner applies that configuration. Without it, members can still use Cowork in Claude Desktop, but the BAA doesn't cover it, so she should confirm both conditions before bringing in protected health information (PHI).